# Worked example: Entra ID sign-in with the `broker` flow in a terminal

An administrator connects Claude Code to the company's cloud provider through the Enterprise Admin Console. Claude Code can sign developers in to a cloud provider itself, with in-app Google, Workforce Identity, or Entra ID sign-in. This company chooses Entra ID, and its sign-in flow is `broker`, which depends on the OS identity broker.

**Day one.** A developer opens Claude Code in a terminal, where the OS identity broker isn't usable. Claude Code still uses the organization's connection, but the developer's own Azure credentials sign the model requests. With Workforce Identity on the same flow, the developer's own Google Cloud credentials would sign them.

**The change.** The administrator turns on **Allow Claude Code to sign in with the browser instead of the Entra broker** after warning the team.

**Day two.** On Claude Code 2.1.345 or later, sign-in now happens in the browser. Claude Code refuses each prompt until the developer runs `/login`. A developer who works in VS Code runs this in a terminal instead:

```
claude auth login --organization-gateway
```

**A similar setting with a different result.** Suppose `broker` were the sign-in flow of a gateway or an Amazon Bedrock proxy, with browser sign-in not allowed. Claude Code in the terminal wouldn't use the connection at all, and `/status` would name the setting. The session would take the provider and credentials set on the computer, which might be a personal Claude login or API key. A computer with no provider set wouldn't start Claude Code.